The SSE event name is the label on each server-sent event in a Claude Messages API stream, written on a line such as `event: message_stop`. Every event also has associated JSON data, and that data contains a `type` field matching the name. A text delta event shows both parts:

```sse
event: content_block_delta
data: {"type": "content_block_delta","index": 0,"delta": {"type": "text_delta", "text": "ello frien"}}
```